**The `config` object of a cloud environment in the Claude API**

`config` is a top-level field in the sample response of the Claude API's beta Get Environment endpoint (`GET /v1/environments/{environment_id}`). For the cloud environment in that sample, it has three members: `type`, set to `"cloud"`, a `networking` object and a `packages` object. Each nested object carries a `type` of its own. Trimmed to those type values, the structure is:

```json
"config": {
  "networking": { "type": "limited" },
  "packages": { "type": "packages" },
  "type": "cloud"
}
```